**Our ticket volume is modest, so I figured automating support with Claude makes no sense for us. Are there reasons besides sheer load?**

There are two in Anthropic's customer support agent guide that concern the answers themselves rather than ticket counts.

One is a need for quick information synthesis. Claude can quickly retrieve, process and combine information from vast knowledge bases, while a human agent might need time to research or consult multiple sources.

The other is a consistent brand voice. You can instruct Claude to represent your brand's tone and values consistently, whereas human agents might vary in their communication styles.

If customers wait while agents look things up, or replies sound different from one agent to the next, these indicators apply to you.